Program logic that depends on the contents of a model's reasoning needs an audit before code moves from Claude Opus 4.8 to Claude Fable 5.2. Showing that text on screen is the supported use, and parsers should treat it that way. If the goal is a human-readable summary of what Claude Fable 5.2 thought, the Messages API setting is `thinking.display`, with the value `"summarized"`.